**Adjusting volume, video and share settings in the Zoom Video SDK for Linux**

Microphone and speaker volume are set with `setMicVolume()` and `setSpeakerVolume()` on `IZoomVideoSDKAudioSettingHelper`, from `getAudioSettingHelper()`. Original size mode is turned on with `setOriginalSizeMode(true)` on `IZoomVideoSDKVideoSettingHelper`, from `getVideoSettingHelper()`. Share settings go through `IZoomVideoSDKShareSettingHelper`, from `getShareSettingHelper()`. All three getters are called on the SDK object, and the partner-built Zoom plugin's singleton-hierarchy guide in anthropics/knowledge-work-plugins groups the returned objects as the settings helpers.

```cpp
video_sdk_obj->getAudioSettingHelper()->setMicVolume(volume);
video_sdk_obj->getAudioSettingHelper()->setSpeakerVolume(volume);
video_sdk_obj->getVideoSettingHelper()->setOriginalSizeMode(true);
```